**Q: The Ads Creation & Copy - Automations.app plugin only does Facebook and Instagram ads, right?**

No, its coverage is wider than that. Facebook and Instagram are included, under Meta Ads, but the plugin's Claude marketplace listing names four more ad platforms. It says that Ads Creation & Copy - Automations.app also drafts Google Ads, TikTok Ads, LinkedIn Ads, and YouTube Ads. For Google Ads, the listing gives a specific format, responsive search ads. That makes five ad platforms in total: Meta (Facebook and Instagram), Google, TikTok, LinkedIn, and YouTube. The verb that the listing uses for all five is "draft."